Kenji tests mobile apps and has Claude inspect UI screenshots with a magnifying tool. His Python loop runs tools only when the stop reason says the model stopped to use one. Now and then a response holds a perfectly complete crop request, the turn also ran into the output limit, and his code never runs the crop.

The fix is to key on the content rather than on `stop_reason`. The Claude Cookbook's hand-written Messages API loop collects every block whose type is `tool_use`, which is the block Claude emits to call a tool, and executes tools whenever that list is non-empty:

```python
tool_calls = [block for block in response.content if block.type == "tool_use"]
if tool_calls:
    messages.append({"role": "assistant", "content": response.content})
    # run each call, append the results, then continue
```

With this test, a turn that emitted a complete call and then hit the token cap (`max_tokens`) still gets its tool result.